**Debug log line: `the API refused this tool's input schema`**

A line containing `the API refused this tool's input schema` in the Claude Code debug log names a Model Context Protocol (MCP) tool whose schema the API rejected in a request. Claude Code recovers by removing some or all of that schema and sending the request again, so Claude can still call the tool. Before v2.1.300, every turn that included the refused schema failed with a 400 error that identified the tool by its position.